The LogMeIn Resolve connector for Claude, which links Claude to the Resolve endpoint management platform, includes tools for assets, software and devices. Its asset tools include `create_asset`, `create_asset_common_model`, `create_asset_label`, `create_asset_location`, `create_asset_location_details`, `create_asset_manufacturer`, `get_asset` and `delete_asset`. For software it has `create_software` and `delete_software`, and for devices it has `get_device`. All of these names appear in the connector's Claude marketplace listing.